Owen, who runs operations for a logistics app, assumes a recurring job for @Claude needs a page of instructions, so he keeps putting it off. The README of the claude-tag-oncall plugin says routine prompts can be short because the plugin's skills fill in the detail. One example schedules the oncall handoff, the report made when the rotation changes:

```
Every <rotation change, e.g. Monday 09:00 <timezone>>, run the oncall
handoff for this channel's rotation and post the report in a new thread.
```

Another sets up a morning sweep of unanswered alerts:

```
Each weekday morning, list alerts in this channel from the last 24 hours that nobody replied to,
with a one-line triage each.
```

Owen fills in his team's rotation time and timezone in the first prompt and uses the second as written.